**Was there a Code with Claude talk on how big European companies are actually using Claude? I'd like examples that aren't all the same use case.**

Yes. The Code with Claude London session "Building AI-native at enterprise scale: monday.com, Doctolib and Delivery Hero" brought together three companies that its description calls among Europe's fastest-scaling tech companies. Each had made a different bet on Claude: an autonomous coding agent at Delivery Hero, organization-wide governance of Claude Code at Doctolib, and Claude inside the product at monday.com. The session covered what the three built, where it broke, and how they stay ahead of a model that changes every few months. Its page on claude.com offers a recording.